# Decision guide: what to do with a Safety Notice

Anthropic's Safety Cases API (beta, within the Compliance API) delivers Safety Notices alongside Safety Cases, the cases that your team investigates and answers. A Safety Notice is a message from Anthropic. It can concern one Safety Case, several, or your organization as a whole, and it may ask for an answer by a set time.

## Step 1: route on `kind.type`

| Value | Meaning | How to answer |
| --- | --- | --- |
| `response_requested` | Anthropic asks you to respond | Respond to the Safety Case |
| `question` | Anthropic asks a question | Contact your Anthropic account team |
| `warning` | Anthropic gives a warning | No answer route is tied to this kind; read `message` |
| Anything else | A kind that Anthropic added | Accept it rather than failing |

Tolerance for the unknown applies across this API. Beyond Safety Notice kinds, Anthropic can add fields, close reasons, `policy_categories` values, and `enforcement_action` types on Safety Cases.

## Step 2: look for a deadline

Read `respond_by`. A timestamp such as `2026-11-30T18:42:07Z` is the deadline, and `null` means there isn't one.

## Step 3: find the context

`case_ids` lists the Safety Cases that the notice names, and `message` holds Anthropic's text. The object also carries `type` (`compliance_review_notice`), an `id` like `rvn_01Jt5Yw2MnQx8VbK4zRcHd6F`, `organization_id`, `kind`, and `created_at`. If you're handling a Safety Notice file instead of the API object, expect the same fields minus `type` and `organization_id`, plus `schema_version`.

## Can notices serve as your only alert?

They can't. Anthropic can write Safety Cases as files to a Case bucket in your own cloud account, and an open Safety Case that has no file there gets no automatic reminder. Discover open work by polling for Safety Cases directly.